**Get User Profile in the Claude API: which headers does it take, and what comes back?**

The endpoint `GET /v1/user_profiles/{user_profile_id}` accepts two optional headers, `anthropic-version` and `anthropic-workspace-id`, and both take string values. The example requests set `anthropic-version` to `2026-10-21`, and the example for Claude Platform on AWS also sends `anthropic-workspace-id`. Credentials are sent alongside these headers; the example call to `api.anthropic.com` uses `Authorization: Bearer $ANTHROPIC_API_KEY`.

The response is a `UserProfile` object. That object is the Claude API's record of an entity that a platform serves through the API, for example an end-user of the platform's product or a company that the platform resells Claude access to.